A hospital network has an IT helpdesk bot and is planning a tool that summarizes patient charts, both on Claude Platform on AWS. The lead developer assumes the charts should go in whichever workspace has the added safeguards turned on.

That placement is not allowed. Enterprise Frontier Safeguards (EFS), a beta feature, is not a HIPAA-eligible service, and the Business Associate Agreement (BAA) with Anthropic doesn't cover it. Protected health information (PHI), which patient charts contain, must never be sent to a workspace that uses EFS.

A different workspace in the same organization isn't the fix either. Workloads with PHI belong in a separate organization with HIPAA readiness turned on, and an organization with HIPAA readiness on can't get EFS. The chart summarizer therefore goes in the HIPAA-ready organization, while an EFS workspace in another organization handles only traffic free of PHI.